Approval before anything ships is one of the features that Travis Bryant, Anthropic's Head of US Mid-Market GTM (go-to-market), values in the tool he uses for sales work: Claude makes a proposal and he signs off, a built-in human-in-the-loop pattern. He also cites prompts that resemble ordinary English and results delivered as docs, web pages and Salesforce updates, the formats he already uses. Bryant groups these points under the interface, which he says is what made him stay with Claude Cowork.